On a platform team, Darnell has been asked to record every action that an internal Claude agent takes and to stop certain actions before they run. The agent is written against the raw Messages API, so he has been threading checks by hand through the request loop: one when a user's message arrives, one ahead of each tool call, one afterward.

Anthropic's Agent SDK for Python covers these moments with lifecycle hooks. A hook is a callback that the SDK fires automatically when a given event happens, so no manual interception is needed. Three hooks match the spots that Darnell was patching: `UserPromptSubmit` for a user submitting a prompt, `PreToolUse` for a tool that is about to run, and `PostToolUse` for the point after a tool is used. Logging and blocking are both among the intended uses of hooks.